`ListFiles`, `ListSkills` and `ListModels` are the IAM actions for three collection routes on Claude Platform on AWS: `GET /v1/files`, `GET /v1/skills` and `GET /v1/models`. `GetModel` authorizes fetching one model with `GET /v1/models/{id}`. On the write side of files, `CreateFile` authorizes `POST /v1/files` and `DeleteFile` authorizes `DELETE /v1/files/{id}`. All six names sit in the `aws-external-anthropic` namespace.